**Who makes the SEO Skills plugin for Claude, and is it one of the verified ones?**

SEO Skills is made by Surendran B, and its listing in the Claude plugin marketplace on claude.com carries the "Anthropic verified" mark. The plugin provides 9 skills for AI agents, all in the area of SEO (search engine optimization) and Search Console work. The two names on the listing say different things. Surendran B is credited under "Made by" as the plugin's author, while Anthropic's name appears in the verification label. The listing can be found at claude.com/marketplace/plugins/seo-skills.